A one-word answer like "yes" is read alongside the question Claude asked in a wider set of Claude Code sessions since version 2.1.337, among them Remote Control and Team and Enterprise cloud sessions. Users on gateways, cloud providers and self-hosted runners are also told, by Claude or by the session's error, when a safety check was refused or may be blocked and who can fix the problem. Both changes are to Claude Code's auto mode.